A reconciliation analyst spends much of each morning on items that did not match overnight. For every one he digs through old records to see how the team fixed something similar, logs it, and writes a message chasing it up.

Anthropic's guide "The AI Investment Firm" assigns those steps to an agent. In its reconciliation use case, a scheduled agent pulls files from sources such as prime brokers and custodians, and code matches positions, trades and cash. An item that fails to match is a break. For each break, the agent does three things: it checks how similar breaks were resolved before, it opens a case, and it drafts the follow-up.

The follow-up is a draft. The guide has the operations team directing the agents' work, and it describes the team working through the breaks that need judgment.